**Q: I'd like something to critique the analyst's drafts in the Chat SDK × Claude Managed Agents quickstart. My guess is that I could add a second agent and show the handoffs in the live feed without reading another stream. True?**

True. The project's CLAUDE.md suggests this extension as a multiagent red-team pass. You add a second reviewer agent, with no tools, to the analyst's roster:

```
multiagent: {type: "coordinator", agents: [...]}
```

The reviewer critiques every draft brief in a session thread. The handoff events, `session.thread_created` and `agent.thread_message_sent/received`, arrive on the same event stream that the bridge between the chat and the Managed Agents session already reads. They can therefore feed the activity feed on the page.